**`ExitWorktree` and worktrees still in use**

`ExitWorktree` in Claude Code began protecting worktrees that are still in use with release 2.1.359 (January 5, 2027). If a subagent or an agent team teammate is still using the worktree, `ExitWorktree` keeps it. Passing `discard_changes` does not override this, so the worktree remains in that case as well.